**What comes back after submitting a batch of Claude requests**

A developer who sends a batch of Message requests to the Claude API gets back a record for tracking it: an identifier (`id`), a status (`processing_status`), a tally of requests by status (`request_counts`), a link to results (`results_url`) and five timestamps (`created_at`, `expires_at`, `ended_at`, `cancel_initiated_at`, `archived_at`). A tenth field, `type`, holds the constant value `"message_batch"`. This record is the Message Batch object (`BetaMessageBatch`), the HTTP 200 response of the Create a Message Batch endpoint, `POST /v1/messages/batches`. Processing begins immediately after creation and can take up to 24 hours.